Within one Office product such as Excel or Word, Office Agent activity is described by six numbers in List User Activity (`GET /v1/organizations/analytics/users`, for Claude Enterprise organizations with a `read:analytics` key). Under `office_metrics.excel`, for example, MCP connector invocations are `connectors_used_count`, different connectors are `distinct_connectors_used_count`, sessions are `distinct_session_count` and skill invocations are `skills_used_count`, alongside `distinct_skills_used_count` and `message_count`. Over a date range, the different-connector and session figures are estimates, typically within 2%; aggregated rows give null for them if the count cannot be computed.